A ticket-triage product for IT help desks launches on Monday from a fresh Claude Platform workspace. The launch checklist puts "turn on encryption with our own key" last, after the first customers are already sending tickets.

That item should move up. With a customer-managed key (CMEK), Anthropic encrypts your data using a key held in your own key management service, and timing matters when attaching it. On a workspace that already serves traffic, the key can take up to a day to take effect. The key should therefore be attached before the workspace serves any traffic.

The revised checklist creates and registers the key, has an Organization Admin select it under **Encryption key** on the Claude Console's Data retention page, and only then sends requests to the workspace. For an older workspace that is already busy, the team allows up to a day.